**Decision guide: HubSpot staging or a scheduling CSV in the canva-creator skill**

The canva-creator skill belongs to Anthropic's small-business plugin, published in the GitHub repository anthropics/knowledge-work-plugins. Its HubSpot Campaign Staging Reference explains how Claude schedules social posts in HubSpot, and what Claude does when the user's HubSpot plan rules that out. The choice depends on three questions.

**Does the user have HubSpot Marketing Hub Professional or higher?** Staging requires that tier. When the user has it, Claude calls the API at the base URL `https://api.hubapi.com` and authenticates with a Bearer token, which can come from OAuth 2.0 or be a private app token.

**Is the tier unknown?** In that case the reference tells Claude to make this call and check the `subscriptionType` on the account:

```
GET /crm/v3/objects/companies?limit=1
```

**Did the social endpoints return a 403?** Claude then explains the situation and offers an alternative, in these words: "HubSpot campaign staging requires Marketing Hub Professional. Your current plan doesn't include it. I can export a scheduling CSV instead — would that work?"

The CSV is the fallback for users below the Professional tier. It can be imported into Buffer, Later or another scheduler that the user prefers. The reference gives the column headers and a sample row:

```
Date,Time,Channel,Caption,ImageURL,Status
```

```
2026-06-03,10:00 AM CDT,Instagram,"Summer Sale: 30% off candles ☀️ ...",https://canva.com/export/...,Scheduled
```

When handing the file over, Claude is to say that it prepared a scheduling CSV because the user's HubSpot plan doesn't include social staging, mention Buffer or Later as import destinations, and give the file path.